**Besides chat data, what else goes away when I hit Logout in the Claude add-in for Office?**

Logging out (More options, then Logout) removes the token or key the add-in had stored, such as a gateway API token or a Microsoft Foundry API key. It also removes your connector sign-ins.

The effect can extend past the app you're in: other Claude panes on the same device can be signed out too, so a log-out in Excel may also sign you out of a Claude pane in Word. Remember as well that logging out permanently deletes saved Claude for Outlook conversations and writing style, after the add-in asks you to confirm.